Bringing media and social intelligence, such as news articles and social posts, into AI tools and workflows is the job of a server offered on the Claude marketplace. The intelligence in question is Meltwater's, and the connection is made by the Meltwater MCP server. Access depends on the user having a Meltwater subscription that is currently active.